The HTTP contract in the Claude Cookbook recipe "Hosting your agent" is the interface that the Python Claude Agent SDK research agent exposes on all three hosting tiers: Docker, Modal and Kubernetes. It consists of two endpoints. One is a health check that returns a small JSON body, and the other takes a message for a given session and streams back SDK messages.

```
GET /health → 200 {"status": "ok"}
POST /sessions/{session_id}/messages → 200 text/event-stream of SDK messages
```

The server behind these endpoints has no auth; that job belongs to a gateway.